Claude Cowork covers three kinds of data work. It runs statistical analysis on your data files, including outlier detection, cross-tabulation, and time-series analysis. It handles data visualization by generating charts from your data. It also performs data transformation, which means cleaning, transforming, and processing datasets. Cowork, available on paid Claude plans, executes such multi-step tasks for you with no terminal required.